Data sent to the Claude API can be protected by not keeping it, or by guarding it for as long as it exists. Not keeping prompts and responses at rest after the response, barring legal or misuse-related needs, is what zero data retention (ZDR) provides. Guarding protected health information (PHI) from start to finish with audit logging, access controls, and encryption, with no requirement of immediate deletion, is the broader set of safeguards, and Anthropic calls it HIPAA readiness.